**How to declare a website for embedding in an MCP App view**

These steps apply to an MCP App in Claude that a remote MCP server serves. A view is one rendered instance of the app's UI, and the goal is to load your own website in an `<iframe>` inside it.

**1. Settle two design questions first.** Claude passes no session to your site, so decide how users will sign in to it. Also check which device features your connector's views lose, such as the camera.

**2. List the origins.** Note each origin that the view puts in an `<iframe>`. Every one needs its own entry.

**3. Declare them on the server.** Add the entries to `_meta.ui.csp.frameDomains` on the view's `ui://` resource. This object declares a single origin:

```json
{
  "_meta": {
    "ui": {
      "csp": {
        "frameDomains": ["https://editor.example.com"]
      }
    }
  }
}
```

**4. Return `_meta` in the right place.** It belongs on the content item that your `resources/read` handler returns.

**5. Keep the related fields together.** Put `csp`, `domain`, and `permissions` under `_meta.ui` on that same content item. Once the content item has `_meta.ui`, Claude ignores `_meta.ui` on the `resources/list` entry, so a field left only on the list entry has no effect.

**6. Configure the site.** Set the site's `frame-ancestors` header.

**7. Check whether the site loads for your connector.** Declaring the origin is only your half of the work. Claude also has to allow that origin for the connector, and the site does not load until it does.